On a workstation under his desk, a robotics researcher runs Claude Code sessions that he drives from elsewhere, and he wanted all of them to start with one shared configuration without setting each up by hand. Claude Code 2.1.321 (November 9, 2026) covered this by adding `--settings <file>` to `claude remote-control`, the command that starts Remote Control sessions. The flag applies the named settings file to every session that the command starts:

```
claude remote-control --settings ./lab-settings.json
```

One condition matters when he edits that file later. If the file changes, no new session starts until `claude remote-control` is restarted. So when new sessions stop appearing right after he has adjusted `lab-settings.json`, the fix is to stop the command and run it again.